**Values the tunnel itself does not store**

After selecting a federation rule while creating an MCP tunnel (research preview on Claude Platform), you might expect the tunnel to keep it. Rules exist at the organization level, though, so the place to look is `platform.claude.com/keys/workload-identity?tab=rules`. A UUID from `platform.claude.com/settings/organization` is required as well. These two values, the federation rule ID (`fdrl_...`) and the organization ID, are what programmatic access adds to the list of deployment identifiers.